**Seat-hold logic for a theatre box office**

A theatre's ticketing team wants an agent to build its seat-reservation service, with a stronger model weighing in on choices such as the database layout. They work in Python.

The fit is an advisor in Claude Managed Agents (beta), a model that the agent consults mid-turn. With the Python SDK, Claude Sonnet 5 does the building and Claude Opus 5.6 advises:

```python
agent = client.beta.agents.create(
    name="Backend engineer",
    model="claude-sonnet-5",
    system="You implement backend features end to end. Consult the advisor before major backend design decisions.",
    multiagent={
        "type": "multiagent_20261001",
        "advisor": {"type": "enabled", "model": "claude-opus-5-6"},
    },
)
```

Only `advisor` is set here, so `subagents` and `workflows` keep their enabled defaults. The agent can therefore also delegate to inline agents, which it defines itself, and start workflow runs. Setting both to `{"type": "disabled"}` keeps all the work in this one agent. Amazon Bedrock offers neither this type nor advisor models.